**Q: We have several developers on a Claude Code plugin that has passed a hundred files. What structure suits something that size?**

Layered architecture is the pattern the plugin-structure skill (plugin-dev plugin) recommends for large plugins of 100+ files, for multiple developers, and for clear separation of concerns. Each top-level directory takes one role. `commands/` serves as the user interface layer, `agents/` as the orchestration layer, and `skills/` as the knowledge layer. Supporting code goes in `lib/`, which is divided three ways: `core/` for core business logic, `integrations/` for external services, and `utils/` for helper functions.